# Architecture brief: four questions to settle before choosing where model calls go

This brief is for a team that plans to run self-hosted Claude Managed Agents, where the server is your own and you pick the service that answers its model calls. That service is the inference provider.

**Do we have access?** Your Anthropic account team handles requests for self-hosted Claude Managed Agents, so contact them first.

**Which destinations are possible?** The server's settings file has an `inference.provider` setting with five values. Each value comes with a different way of authenticating.

- `anthropic` is the default. It calls the Claude API with `ANTHROPIC_API_KEY`.
- `bedrock` calls Amazon Bedrock with your AWS credential.
- `vertex` calls Claude Models on Google Cloud (Google managed) with Google Application Default Credentials.
- `foundry` calls Microsoft Foundry with a Foundry API key or Microsoft Entra ID.
- `gateway` calls a model gateway that you run, with a key or token that the gateway accepts.

**Will our agents keep their capabilities?** That depends on the choice, because certain tools and agent settings vary with the provider. List what your agents use and compare it with feature support by inference provider before you commit.

**Do we still need a Claude API key?** Only the default provider needs one. With any of the other four values, the server disregards `ANTHROPIC_API_KEY`, `ANTHROPIC_AUTH_TOKEN`, and `ANTHROPIC_BASE_URL`. A single case breaks that rule: a model gateway whose key you have told the server to read from one of those variables.